`span.model_request_end` tells a Claude Managed Agents client using event deltas (beta) to close any live preview that its buffered event has not yet reconciled. No further deltas will come for that preview. The event still arrives when a turn errors or is interrupted, cases in which the buffered `agent.message` might never be delivered.